**Q: I'm new to all this and learn best with someone showing me. Does Anthropic run any training for small business owners?**

Anthropic offers three routes alongside Claude for small business. The first is the Claude SMB Workshop, a hands-on session. Past workshops were held in Raleigh, NC; Tampa, FL; Bentonville, AR; Savannah, GA; and Memphis, TN. The second is partner-led virtual webinars, with past ones from Atlassian, Alignable, TikTok, Clay and Xero. The third is the free AI Fluency course. Anthropic suggests the webinars or the course for owners who can't make it to a workshop.